### Computing Claude Code policy at startup

A fixed managed settings file holds the same values until someone edits it. An organization that wants Claude Code policy to depend on device posture, on identity, or on what a remote service returns can deploy a program that works the settings out each time Claude Code starts. The program runs ahead of the first prompt, and what it emits serves as the session's managed settings. Administrators point Claude Code at that executable with the managed setting `policyHelper`.